**`allowed_scopes` on `mcp_server_managed_auth_updated`**

`allowed_scopes` lists the OAuth scopes that enterprise managed authorization (auto-connect) may request for an MCP server after a settings change. It belongs to the `mcp_server_managed_auth_updated` activity in the Claude Compliance API feed (`GET /v1/compliance/activities`) and is a single space-delimited string, not an array. Null means that no scope restriction is configured, or that the server has no managed authorization settings. An empty string means something else: a restriction exists and permits no scopes.

```json
{
  "type": "mcp_server_managed_auth_updated",
  "allowed_scopes": ""
}
```